**Claude Opus 5 and Claude Opus 4.8 as a cost baseline**

Claude Opus 5 and Claude Opus 4.8 give a migration to Claude Fable 5.2 an identical starting point for cost. Prices are in USD per million tokens.

| Token type | Claude Opus 5 | Claude Opus 4.8 | Claude Fable 5.2 |
|---|---|---|---|
| Input | $5 | $5 | $8 |
| Output | $25 | $25 | $40 |
| Prompt cache read | $0.50 | $0.50 | $0.20 |

The cache read price differs by model, so $0.50 describes the two Opus models shown here.